A digest mismatch is not the only way a file of an MCP-served skill fails verification. Being absent from the `resources` manifest in the skill entry that the host holds has the same effect. A host working under that entry is therefore barred (MUST NOT) both from reading such a file and from presenting it to the model as part of the skill. The Model Context Protocol Skills Extension (SEP-2640, Final, created 2026-04-23) applies this even when the file is reported by `resources/directory/read`.